**What the briefing agent loads before reading any channel**

Knowing where it left off and what it has already said requires the agent to load saved state early in a run. `bookmarks.json` gives the last-read position per source, `ledger.md` lists items reported before, and `notes.md` and the most recent run record are read as well. Even earlier comes a fresh read of `preferences.md`, with an instruction to halt if it says stop. These are the first two run steps of the Daily brief quickstart, written in the body of `agents/daily-brief/agent.md`.